**Half the tools on my MCP server are public lookups and half touch the user's account. It feels silly to force a login before anyone can try the public ones in Claude. Is there a way around that?**

There is, and it's called lazy authentication. With lazy authentication on a Claude connector, the tools that have no need for a person's account are usable immediately. The sign-in prompt comes later, at the point where Claude reaches a tool that does depend on their account. In your case, someone could run the public lookups straight after connecting your remote MCP server and would be asked to sign in only once Claude got to one of the account-specific tools.